**How do I hand my files to Claude Cowork for a prototype?**

*I've got a spec, a tokens file and a CSS export in three different places. What's the right way to give them to Cowork, and where does the result go?*

Gather them into one folder on your machine and point Claude Cowork at it. That becomes your working folder. It should hold the flow description or spec, the component library export, your tokens and any sample content. A folder called Prototypes / Invite-Flow might contain:

```
invite-flow-spec.docx
tokens.json
design-system.css
```

Cowork reads its inputs from the working folder and writes the prototype HTML back into a subfolder of it, for example prototype/index.html if your prompt names that path.